**Resume setup** is a banner in Claude for Government that sits at the top of the tenant admin pages for as long as the required setup steps of the tenant are incomplete. Its button opens the tenant setup wizard, the guided flow that gets a new deployment ready for an agency. A tenant administrator who lands in a different view after signing in can use the footer links to reach the tenant view, where the banner is shown.